# Lecture notes: reading the argument lists of the Go platform functions

Each cloud platform that serves Claude has its own subpackage under the Anthropic Go SDK's module path, `github.com/anthropics/anthropic-sdk-go/v2`. There are five: `vertex`, `googlecloud`, `bedrock`, `aws` and `foundry`. Today we set `bedrock` (Amazon Bedrock) aside and sort the other four by the arguments that their entry points take.

**Group one: context plus config.** Two packages construct a client from `ctx` and a config struct.

- Claude Platform on AWS: `anthropicaws.NewClient(ctx, cfg)` with `anthropicaws.ClientConfig`, where `anthropicaws` is an import alias for the `aws` package.
- Claude Models on Google Cloud (Anthropic managed): `googlecloud.NewClient(ctx, cfg)` with `googlecloud.ClientConfig`.

Both clients are in beta, and both take a workspace ID. The config field is `WorkspaceID` in each case. The environment variables differ: `ANTHROPIC_AWS_WORKSPACE_ID` for the first and `ANTHROPIC_GOOGLE_CLOUD_WORKSPACE_ID` for the second.

**Group two: config alone.** Microsoft Foundry uses `foundry.NewClient(cfg)`. No `ctx` is passed, only a `foundry.ClientConfig`. On that config you set `Resource` and a credential, which is either `APIKey` or, for Microsoft Entra ID, `AzureADTokenProvider`. As an alternative, set `ANTHROPIC_FOUNDRY_API_KEY` and `ANTHROPIC_FOUNDRY_RESOURCE` in the environment.

**Group three: positional arguments.** Claude Models on Google Cloud (Google managed) uses the `vertex` package, whose functions list their inputs one by one. `vertex.WithGoogleAuth(ctx, region, projectID)` takes three. `vertex.WithCredentials(ctx, region, projectID, creds)` takes the same three and adds credentials as a fourth.

**Exam hint.** Google Cloud appears in two groups. The Google managed offering goes with `vertex`, and the Anthropic managed offering goes with `googlecloud`.